**Why older chats appear first in a compliance chat listing**

Oldest first is the direction in which the Claude API lists chat metadata for compliance review: time runs ascending through the results. Chats that share a timestamp are put in order by their id. Which timestamp counts, creation time or last update time, is decided by the sort key `order_by` on the List chats endpoint, `GET /v1/compliance/apps/chats`.